A developer extends a bug-triage bot from the Messages API to Claude Managed Agents and reuses the 429 handler. That handler stops when it sees the error code `enforced_spend_limit_reached` in `error.details.error_code` and otherwise retries without end. One day it loops for hours.

The code is added on the Messages API. Other APIs that return the monthly spend-cap 429 `rate_limit_error`, Claude Managed Agents among them, leave it out. On those APIs the `message` is the only difference between the spend cap and an ordinary rate limit, and the message should not be matched in code.

So a missing code on Claude Managed Agents doesn't prove that the 429 is a rate limit. A spend-cap 429 goes on failing until access resumes. The bot should limit its retries after any 429, then stop and log the message for a person to read.